**Tracking a registered bucket from creation to deletion**

An organization that registers its own bucket as External Storage can review that storage's history through the Claude Compliance API endpoint `GET /v1/compliance/activities`. The tagged ID in the `external_storage_id` string ties the related entries together. Registering the bucket produces `org_external_storage_created`, and activating it produces `org_external_storage_activated`. An update is logged as `org_external_storage_updated`, the beginning of draining as `org_external_storage_draining`, and deletion as `org_external_storage_deleted`, for five types in total.